**Finding out which course weeks can move**

A teacher who keeps reshuffling a course needs to know which weeks must stay put because later material depends on them, and which can go anywhere. Uploading the syllabus to a Claude chat and asking about topic order answers that question visually. The reply contains a graph of the dependencies between topics, rendered in the chat itself, with prerequisite-bound weeks distinguished from rearrangeable ones. This in-chat dependency graph is how Claude supports syllabus planning.